Glovo in Claude, the Glovo plugin offered in the Claude marketplace, lets a user narrow the products it finds. According to its listing, results can be refined on five criteria: budget, brand, features, ratings and the user's preferred stores. The plugin also shows live availability, prices and details about each store.